A developer reviewing the request that creates an exchange account in Tres Finance sees credentials wrapped in quotes and backslashes, and he is tempted to tidy them into a nested object. The tres-wallets-upload skill in the TRES Finance plugin for Claude Code marks this as an important point: in the TRES `updateBatchInternalAccounts` mutation, an exchange account's `platformKeys` must be a JSON string, not an object. The escaped form is the intended one:

```json
"platformKeys": "{\"api_key\": \"...\", \"api_secret\": \"...\"}"
```

The string is built from `field.mapping` to value pairs. `mapping` is the key that the `exchangeRequiredFields` query returns for each credential field, and the value is what the user supplied for that field. The outer quotes and escaped inner quotes make the whole set of pairs a single string, so he should leave them in place.